Priya runs the proxy that sits between her company's Claude Desktop installs and its model provider. After an update, she noticed requests for a safety review coming from staff who approve Claude's work by hand and never let it act on its own. Developers working in Code the same way sent nothing of the kind.

This is expected on an LLM gateway deployment of Claude Desktop 19.28495.1 or later. A session in the Claude tab in **Manual** mode asks the model provider behind the gateway for its review, just as sessions in Auto mode do. The provider's decision on each action is called a verdict. Code sessions are the exception: in **Manual** mode they don't ask for a review of shell commands. Priya should therefore expect review requests from the Claude tab in both modes, and none for shell commands from Code sessions in **Manual** mode.